**I'm wiring up console and network logs for Claude's browser use tool. Can I pass through whatever my automation library captures?**

Clean it first. The entries you return for `read_console` and `read_network`, two optional members of the Claude API's `browser_toolset_20260801` toolset, are controlled by the page, and they often contain secrets. A typical case is a token sitting in a request URL, which would land in Claude's context because every network line includes the URL.

Before returning the text, do two things in your executor, the code that runs Claude's browser calls. Redact credential-like values that you don't want in Claude's context, and truncate very long entries. Since the page decides what these logs say, treat them as untrusted input, like everything else a webpage supplies.